**What `mcp-tunnels-2026-06-22` is for**

The beta name `mcp-tunnels-2026-06-22` is sent in the `anthropic-beta` request header of the Claude API:

```http
anthropic-beta: mcp-tunnels-2026-06-22
```

Developers who send it are calling a research preview, one that may change with no deprecation period beforehand. The endpoints that require this header are found under the path `/v1/tunnels`, and together they make up the Claude Tunnels API.